The effort parameter (`output_config.effort` in the Messages API, which controls token spending) is the first thing to change when Claude Opus 4.7 reasons shallowly on complex problems. Raise the level rather than prompting around the weakness. If latency requires effort to stay low, add targeted guidance to the prompt, for example: "This task involves multistep reasoning. Think carefully before responding."